Reaching the monthly spend cap on the Claude Messages API produces a 429, the status that ordinary rate limiting also uses. Only the error code, `enforced_spend_limit_reached`, marks the difference. A batch script written with the latest Python SDK that lists `except anthropic.RateLimitError` first treats the cap like any rate limit, because that branch catches the code too. The fix is to move the spend cap branch to the top, so that the first clause is `except anthropic.EnforcedSpendLimitReachedError`.